**Got a curl command for pulling a Managed Agents session from Bedrock?**

Here is the full request to the beta Get Session (Amazon Bedrock) endpoint:

```bash
curl https://bedrock.$AWS_REGION.amazonaws.com/anthropic/v1/sessions/$SESSION_ID \
    -H 'anthropic-version: 2026-10-21' \
    -H 'anthropic-beta: managed-agents-2026-04-01' \
    --aws-sigv4 "aws:amz:$AWS_REGION:bedrock" \
    --user "$AWS_ACCESS_KEY_ID:$AWS_SECRET_ACCESS_KEY" \
    -H "x-amz-security-token: $AWS_SESSION_TOKEN"
```

Set five environment variables before running it: `AWS_REGION`, `SESSION_ID`, `AWS_ACCESS_KEY_ID`, `AWS_SECRET_ACCESS_KEY` and `AWS_SESSION_TOKEN`. The `--aws-sigv4` flag has curl sign the request with the key pair passed to `--user`, and the last header carries the session token. The two `anthropic-` headers are optional for this endpoint. A successful call returns a 200 response with the session as JSON.